**Q: Every tool call in Claude for M365 produces an `agent.tool_execution` span, right?**

No. In the telemetry sent to a custom OpenTelemetry collector, these calls have none:

- Calls from a PowerPoint slide worker (started by `delegate_slides`, with a Claude account sign-in) that the add-in drops without running: one in a reply that is cut off at its length limit, that arrives after the worker's last look at its slide, after Stop, or after the worker's time limit, or that also holds a tool the model provider runs.
- A worker's web search, web fetch, tool search, or code execution. The worker is stopped when the reply holding that call arrives.
- A web search run by the check behind Word's `explain_edits` tool.

The last two kinds show only as the `agent.subagent_stream` spans of the model requests that made them.